Priya maintains a small online shop's backend. She reopens yesterday's long Claude Code conversation about a payment bug out of habit, although today's job is unrelated: rewriting email templates. The "Resume this conversation?" dialog appears with an estimate of the share of her 5-hour usage limit that the saved conversation would use.

The choice depends on whether the next task still needs that conversation. **Resume** fits continued work on the payment bug. **Start a new conversation** fits the email templates, and the estimate doesn't apply to her first message there. The old conversation stays reachable, because she can run `/resume` at the prompt to reopen it later. If the option says that Claude can look up this conversation, she can still refer to the earlier work from the new one. The dialog can appear on Pro, Max, and Ultra plans.